**Two identity issuers, two gateways**

Suppose two divisions of a company sign in through different OIDC issuers and both want Claude Code routed through a self-hosted server. They need two instances, one for each issuer. The reason is a limit of the Claude apps gateway: a single gateway works with exactly one OIDC issuer and has no multi-tenant mode that would let the divisions share it.